**Q: Since Claude Duet uses my Claude account, I expected every project and connected app to carry over. Why is some of it missing?**

Those gaps are known limitations of the research preview. Claude Duet runs on your Claude account and has access to the memory, skills, and connectors you've set up in Claude, but the coverage isn't complete. It can't see all of your projects yet. Connectors, the links between Claude and your apps, vary as well: some work with limits in Claude Duet, and some aren't available there yet. To find out whether a particular app is affected, look at the help center's list of limitations, which says which connectors fall into those groups.